`ai-tool-handoff` is the skill in the corporate-legal plugin of Anthropic's claude-for-legal GitHub repository that passes bulk document review to Luminance or Kira. Two conditions are named for using it. One is that the corpus, meaning the set of documents to review, is too large. The other is that the team prefers a dedicated platform for the review.